Agent teams can be on alongside Code Mode in Claude Code v2.1.326 or later. Code Mode is the experimental feature in which Claude writes JavaScript that makes several tool calls in one step. Whether teammates use it depends on the display mode. In the default in-process display mode, teammates run in Code Mode. In split panes, teammates start without it.